**Q: First time doing this. What are the actual clicks to invite another organization to share our SSO on claude.ai, and is there a deadline?**

A Team or Enterprise organization sends a merge proposal, which invites another organization into its parent organization to share single sign-on (SSO) configuration:

1. Under Merge Organizations, click "Invite".
2. Search for the organization, select it and click "Next".
3. Check the member count, then click "Invite".

The invited organization's Admins/Owners receive the proposal by email, with the subject "Parent Organization Update: New Member Organization Proposed". There is a deadline: the proposal must be approved within 14 days.